"Those advertised numbers probably aren't for people like us," a nurse tells her partner as they look at home loan rates online. They know roughly what the house will cost, how much cash they can put down and where in Canada they want to live, and they want figures that reflect those details.

Ratehub Mortgage, a plugin that can be added to Claude from the Claude marketplace, lets users customize results by three inputs: home price, down payment and location. Ratehub says that customizing this way shows "personalized mortgage rates you can actually qualify for". That wording is Ratehub's own claim in its listing.

The couple would therefore state all three details when asking Claude for rates: the price of the home, the size of their down payment and the place where they are buying. The listing says the options can then be compared side by side.